**Document and image source types in Managed Agents on Bedrock**

`BetaManagedAgentsBedrockDocumentSource` and `BetaManagedAgentsBedrockImageSource` are the union types for document and image source variants in the beta Managed Agents API on Amazon Bedrock. The document union has two variants, base64 and plain text. The image union has a single variant, base64.

```
BetaManagedAgentsBedrockDocumentSource =
  BetaManagedAgentsBase64DocumentSource
  or BetaManagedAgentsPlainTextDocumentSource

BetaManagedAgentsBedrockImageSource =
  BetaManagedAgentsBase64ImageSource
```